**Q: We run on Claude Platform on AWS. Do I delete a file with the same bearer-token curl call as on api.anthropic.com?**

The call looks different. On Claude Platform on AWS, the Delete File request (from the beta API reference) goes to a regional AWS host, is signed with AWS SigV4 (AWS's request signing scheme), and carries a workspace ID header:

```bash
curl https://aws-external-anthropic.$AWS_REGION.api.aws/v1/files/$FILE_ID \
    -X DELETE \
    -H 'anthropic-version: 2026-10-21' \
    --aws-sigv4 "aws:amz:$AWS_REGION:aws-external-anthropic" \
    --user "$AWS_ACCESS_KEY_ID:$AWS_SECRET_ACCESS_KEY" \
    -H "x-amz-security-token: $AWS_SESSION_TOKEN" \
    -H "anthropic-workspace-id: $ANTHROPIC_AWS_WORKSPACE_ID"
```

Your access key ID and secret go in `--user`, the session token goes in `x-amz-security-token`, and the workspace goes in `anthropic-workspace-id`. The region shows up twice, in the hostname and in the `--aws-sigv4` string.